**Clicks drift on a Retina Mac**

A desktop agent on a macOS Retina display whose clicks keep missing in one direction most likely has a scaling gap. Retina screenshots are captured at a device pixel ratio of 2, which makes the image twice the resolution of the logical screen coordinates. More generally, Claude's computer use tool returns positions measured in the screenshots the application sent, and using them unscaled on a differently sized display shifts every click. The remedy is coordinate scaling: adjust each value by the ratio of screen size to screenshot size, and include the 2x factor on Retina hardware.